A developer building a language-tutoring app wants Claude to have a tool for remembering things about each learner. She drafted a definition called `student_notes`, and her handler looks for that name when the model asks to use a tool.

The Claude API's beta Messages endpoint (POST `/v1/messages`) offers the memory tool, whose definition has two required fields with fixed values:

```json
{"type": "memory_20250818", "name": "memory"}
```

The `type` is `memory_20250818`, and the `name` must be `memory`, so `student_notes` cannot serve as the name of this tool. `memory` is how the model calls the tool, and it is the name that appears in `tool_use` blocks. Her handler should therefore match on `memory`, neither on her old label nor on the versioned `type` string.